**The next turn may bypass the requested model**

A user's question is refused by the requested model, a fallback model answers it, and ten minutes later the user sends a follow-up in the same conversation. The Claude Messages API can route that follow-up to the fallback model without trying the requested one first, since another decline is probable. This holds for roughly 1 hour after the fallback. Within server-side fallback (beta `server-side-fallback-2026-07-01`), the behavior is known as sticky routing.